**Is there a ready-made way to get Claude to digest our engagement survey comments? I have a pile of free-text answers and not much time.**

Yes. Claude Academy has an HR use case called "Engagement survey to action plan" that runs in Claude Cowork and is listed at 10 minutes. You give Claude the open-text responses from your engagement survey, and it returns a one-page People brief. That brief holds the top themes found in the comments, supporting quotes for each theme, and a 30-day action plan. The workflow covers an optional plugin, connectors for your tools, a working folder for the survey files, and a prompt you copy into Claude.